**A colleague says there's a command-line option for trying split panes with Claude Code agent teams just once. I searched `claude --help` and found nothing, so I think she's mistaken.**

Your colleague is right. The flag is `--teammate-mode`, and it's experimental, like agent teams themselves. It doesn't appear in `claude --help`. It sets the display mode for a single session, so you can try it without editing `teammateMode` in your settings file:

```bash
claude --teammate-mode auto
```

With `auto`, each teammate opens in its own pane when you run Claude Code inside tmux or iTerm2, and teammates run in-process, inside your main terminal, elsewhere. Split panes require tmux, or iTerm2 with the `it2` CLI.